Marisol teaches online and is helping build a tool that captures a lecturer's shared slides a couple of times per second. Her teammate wants smoother footage of the lecturer's camera. They need to know whether one picture format serves both jobs.

It depends on the frame rate. In Zoom RTMS, the protocol that sends meeting media to a client, the `MEDIA_PAYLOAD_TYPE` enum holds the codecs, and the RTMS data types reference in the Zoom plugin for Claude (anthropics/knowledge-work-plugins) ties the three for video and screen share to fps, or frames per second:

```
5  JPG    Video/Share - when fps <= 5
6  PNG    Video/Share - when fps <= 5
7  H264   Video/Share - when fps > 5
```

At two frames per second, Marisol's slide capture can use `JPG` or `PNG`, and both still apply at exactly 5 fps. The teammate's camera footage, running above 5 fps, calls for `H264`.